**Halfway through a long Managed Agents session I added a second GitHub repo, and it has a perfectly valid `.claude/skills` folder. Shouldn't its skills have been discovered?**

No. Claude Managed Agents looks for repository skills only once, when the session starts. A repository added to a session that is already running is not scanned for `.claude/skills`, even if each skill sits correctly at `.claude/skills/<skill-name>/` in the repository root.

Timing is the issue here, not your layout. To make those skills available through discovery, start a new session with the repository mounted as a `github_repository` resource from the outset. The session must use a cloud sandbox, as self-hosted sandboxes don't support that resource.